**`messages.0.content.0:` appears only for base64 images**

`messages.0.content.0:` is an example of the leading position in Claude's oversized-image error, which is raised for blocks with `"transformations": {"oversized_image": "error"}`. It points to the failing image within the Messages request. Only embedded base64 images receive it. Images supplied by URL or file ID are checked after their bytes have been fetched, and their rejection carries the same message minus the position, so it does not identify which image failed.